How do you fetch the second batch of people? A developer writing a newsletter-list builder for a telecom company's Claude Enterprise members has already used the activity log, where she moved through results by record ID, and she assumes the member list works alike.

The Compliance API has two paging styles. Its Activity Feed uses `before_id`/`after_id` cursors. Its directory endpoints, such as List organizations and List organization users, use a token: when a response has `has_more: true`, its `next_page` value goes into the `page` query parameter of the next request, unmodified.

```bash
curl --fail-with-body -sS -G \
  "https://api.anthropic.com/v1/compliance/organizations/91012d09-e48b-438e-a489-1bebfd8fa6f9/users" \
  -H "x-api-key: $ANTHROPIC_COMPLIANCE_ACCESS_KEY" \
  -H "anthropic-version: 2026-10-21" \
  --data-urlencode "limit=500" \
  --data-urlencode "page=page_8aW5kZXgicG9zaXRpb25fdG9rZW5fOTE0"
```

This cURL request carries the token from the previous response exactly as received. The users endpoint needs a Compliance Access Key with `read:compliance_user_data`.